An engineering director must ask the finance-minded head of her company for time to clean up old code. He has already said that new features cannot stop, and he wants a reason and a cost for every item. She wonders what document would satisfy him.

The `tech-debt` skill in Anthropic's Engineering plugin (GitHub repository anthropics/knowledge-work-plugins) tells Claude what to deliver: "Produce a prioritized list with estimated effort, business justification for each item, and a phased remediation plan that can be done alongside feature work."

That output answers each of his conditions. The prioritized list shows the order, the estimated effort gives the size of the work, and the business justification supplies a reason per item. The remediation plan, which sets out the fixes in phases, is meant to run next to feature work. Asking Claude for a "technical debt audit" triggers the skill.